An account manager at a veterinary note-taking service reads a log line saying that a clinic's token was "revoked" and prepares to call the clinic to ask why it left. The developer suggests holding off.

Clinics pay for their own usage through linked billing, a beta feature of Claude Platform's Claude API, and the service calls Claude with each clinic's access token. When the service refreshes a clinic's OAuth tokens, the earlier access token is revoked as part of the refresh. A request still carrying that older token can therefore get a 401 `authentication_error` with "revoked" in `error.message` while the connection, the record tying the clinic's Claude organization to the service's user profile, remains in place.

The word alone proves nothing about the clinic leaving. The developer resends with the newest access token, or refreshes the tokens.